**I remember that you always have to request access before using fast mode on the Claude API. Still the case?**

Not for every model. Some Claude models come with a default fast mode rate limit, and if your usage tier qualifies, you can send `speed: "fast"` requests to them without asking for access first. Whether this covers you depends on both the model and your organization's tier. The Rate limits page in the Claude Console shows the limits you have.

Keep two conditions in mind when planning. Fast mode is in research preview for Claude Opus 5, and Claude Platform on AWS doesn't offer fast mode at all.